Each Friday, a middle school band director assembles the family newsletter, sorts his lesson folders and refreshes a list of practice resources. The chores barely change from week to week, and he wishes they would run without him restarting them. Anthropic presents Claude Cowork to teachers as a way to cut down on this kind of repetitive work. The teacher sets a task up once, and Claude then handles it on a schedule in Cowork. Anthropic's examples are newsletters, lesson folders and resource lists, which match all three of his chores. Cowork is presented with Claude for Teachers, Anthropic's free offering for US K-12 educators and districts, where educators can also use it to update existing files on their desktop.